Priya, a wedding photographer, books travel from her phone between shoots. Her usual worry comes after paying: how long until the booking is actually confirmed, and where will she find it when she is standing at an airport counter with two camera bags?

The listing for AUTONOMAD, a travel plugin in the Claude marketplace, speaks to both questions. After Priya picks her flights, hotels and tours, Claude gives her one link to book them together with a single payment. AUTONOMAD says that a booking made through this link is "confirmed in seconds and saved to Apple Wallet." So the stated wait is a matter of seconds, and Apple Wallet is the place she would look for the booking afterward. The timing and the Apple Wallet saving are both AUTONOMAD's own claims.